**Where can I copy "the" default compaction prompt from? I want to pin it in our repo.**

*We call several Claude models through the Messages API.*

No single prompt covers them all. With threshold compaction (the beta `compact_20260112` edit, header `compact-2026-01-12`), the default summarization prompt varies by model, so one pinned text won't describe every model you call.

Two things hold across all the defaults. Each instructs Claude to write its summary inside `<summary></summary>` tags, and each asks for the information needed to continue the task in a future context window.

A model's default applies whenever the edit's `instructions` field is left at `null`. Supplying your own text in `instructions` replaces that default completely.